**Oversized request to Claude got rejected, and it looks like Cloudflare answered rather than Anthropic. Is something misrouted?**

Nothing is misrouted. When a request exceeds the size limit on the first-party Claude API, Cloudflare returns the 413 `request_too_large` error before the request ever gets to the API servers. The cause is simply that the body is over the endpoint's maximum, such as 128 MB for the Messages API.

To handle it in an SDK, catch the 413 class: `ContentTooLargeError` in both Python and TypeScript, and `AnthropicContentTooLargeException` in C#. In Python, with `send_request()` standing for your own API call:

```python
try:
    send_request()
except anthropic.ContentTooLargeError:
    print("413: shrink the request body")
```

Reduce the payload below the limit before you send it again.